**Can Managed Agents onboarding work from a web page instead of questions?**

*I already have a page I want to onboard from. Must I sit through the interview and retype things, or can I point the command at a link?*

Point it at the link. Put the URL right after the subcommand:

```
/claude-api managed-agents-onboard https://...
```

Here `https://...` stands for your page's address. When a URL follows `managed-agents-onboard`, the page it names replaces the Claude Managed Agents onboarding interview. Run with no argument, the same command conducts the interview, starting with an open question about what the agent should do and what triggers it. A third form takes a quickstart template name, such as `deep-researcher`, in the position where the URL would go.